**Q: How can I see exactly which endpoints our deployed Claude apps gateway exposes, and can I count on them staying the same?**

Ask the gateway itself. Every running Claude apps gateway serves a protocol reference at `GET /protocol`:

```bash
curl https://claude-gateway.internal.example.com/protocol
```

Substitute your gateway's hostname. The response describes the endpoints offered to Claude Code clients, covering SSO sign-in, inference, managed settings delivery, model discovery, and telemetry.

On stability, the commitment is limited. Breaking changes to the protocol get announced ahead of time, but there is no guarantee of backwards compatibility forever, so anything you build against these endpoints may need updating when a change is announced.